Whether a path was given decides which tool Claude calls first when opening a PDF with Anthropic's PDF Viewer plugin. With nothing specified, the user needs to see which documents are available, so the instruction is to begin with `list_pdfs`. With a file path or URL in hand, the instruction is to pass it to `display_pdf`. Both rules belong to the plugin's `/pdf-viewer:open` command, in the GitHub repository anthropics/knowledge-work-plugins.